**Do I need to sign in to Google again for every new Claude chat where I want email help?**

You don't. Connecting Gmail to Claude is a one-time job done from your connector settings. After that, Claude can use the Gmail connector in any conversation where you turn it on.

To switch it on, select **+** at the lower left of the message box, find **Gmail** under **Connectors** or **Plugins**, and turn it on. Then ask something that needs your email, or have Claude write a message for you.